**I'm about to do an admin login with `ant` for Terraform, then go back to working on my agents. Will my usual profile stay active?**

No. This command switches the active profile to `admin`:

```bash
ant auth login --profile admin --scope org:admin --base-url https://api.anthropic.com
```

Managed Agents resources in the beta Anthropic Terraform provider need a credential that acts in one workspace of the Claude API, so plan the way back. Before the login, run `ant profile list` and note the profile marked `*`. Afterwards, run `ant profile activate <profile>` with that name. If nothing was marked, or `admin` was, activate another workspace login instead. With no workspace login at all, create one by running `ant auth login --profile default`.